**Criterion-by-Criterion Evaluation**

Criterion-by-Criterion Evaluation is the third numbered part of the audit justification document written by the Prior Authorization Review skill (anthropics/healthcare). For every coverage criterion in the applied policy, it gives the text of the specific policy requirement, a status of MET, NOT_MET or INSUFFICIENT with a visual indicator, and a confidence percentage. Supporting Evidence follows as a numbered list of specific clinical facts from the documentation, and a Clinical Rationale explains why the criterion received its status.